Code with Claude London, held on May 19, 2026, had several recorded sessions presented by Anthropic speakers. They included the opening keynote and two talks on Claude Code, "What's new in Claude Code" and "Beyond the basics with Claude Code." Other recorded Anthropic sessions were "Memory and dreaming for self-learning agents," "Picking the right model," "Designing with Claude: From prompt to production," and "How to get to production faster with Claude Managed Agents."